After a warehouse fire, counsel for a furniture importer expects a lawsuit against the storage company. She worries that its emails and phones will be wiped in the ordinary course before anyone files.

She needs a preservation demand, a letter telling the other side to keep its evidence. The `/demand-draft` skill, part of the litigation-legal plugin in Anthropic's claude-for-legal repository, has an eight-part skeleton for it, used when the team has provided no example letter (seed doc).

The letter names the parties and the anticipated dispute. It defines scope by categories of documents, data, systems and communications, lists custodians (named individuals expected to have relevant material), and gives a date range. It states the affirmative preservation obligation: suspend auto-delete, preserve metadata, preserve devices. It then lists the consequences of spoliation, the loss or destruction of evidence: adverse inference, sanctions, fee-shifting. An acknowledgment request and a signature block finish it.